The JSON schema that the Anthropic Java SDK generates from a tool class (a class registered with `addTool` on the beta `MessageCreateParams` builder) can be refined in five ways, each with its own annotation. Describing the tool takes `@JsonClassDescription`, and renaming it takes `@JsonTypeName`. A parameter gets its description from `@JsonPropertyDescription`. Leaving out a `public` member calls for `@JsonIgnore`, while adding a non-`public` one calls for `@JsonProperty`.

```java
@JsonClassDescription("Get the weather in a given location")
static class GetWeather {

    @JsonPropertyDescription("The city and state, e.g. San Francisco, CA")
    public String location;
}
```